The next connection is the moment when a Claude IP allowlist change starts to apply to an MCP tunnel client that is already connected in Claude Enterprise. Anthropic checks the egress address when a tunnel client connects, so an open connection is unaffected until then. That next connection happens within 24 hours, which makes 24 hours the longest wait for the change to take effect.